**Agent on Bedrock: any feature-specific searches for the SDK upgrade?**

*Our Python agent uses the tool runner and reaches Claude through Bedrock. Beyond the general cleanup for `anthropic` 0.x to 1.x, what applies to a setup like ours?*

Two signals on the inventory fit your setup. `compaction_control` marks client-side tool-runner compaction, so any match goes on your hit list. `AnthropicBedrock(` and `AsyncAnthropicBedrock(` mark the places where Bedrock clients are created, and those clients may rely on the old region fallback.

```bash
rg -n -F 'compaction_control' src/
rg -n -F 'AnthropicBedrock(' src/
```

Because `-F` matches literal substrings, the second command finds the async class too. A Bedrock match is a prompt to check how that client gets its region; the client may or may not depend on the fallback.